Making an agent that operates a computer or a browser more reliable and more cost-effective involves a set of common patterns. Anthropic's browser automation demo README names them as trajectory recording, a sandboxed shell, batched tool calls, server-side compaction, prompt caching, image sizing and pruning, and explicit tool definitions. According to that README, in the `browser-use-demo` folder of `claude-quickstarts`, the place to see these patterns is the Computer Use Best Practices quickstart.